Invite creation through `POST /v1/organizations/invites` is closed to some Claude Enterprise organizations. If the organization's identity provider provisions users automatically, by JIT or by SCIM, the Admin API cannot create invites for it. An identity provider is the system that manages the company's user accounts, and provisioning means that it adds those users to the organization. Either of the two methods is enough for the restriction to apply.